**Per-place connector access in Claude Tag**

Connector access in Claude Tag, Anthropic's Claude integration for Slack, is applied per place. A connector links Claude to an outside service, and a Slack channel gets one in three ways: from the channel's own page in the Claude Tag admin settings, from the channel's workspace, or from a bundle (a group of access items) that applies there. Because each channel's access is worked out on its own, Claude can use a service in one channel and report no access to the same service in another. The failing channel likely has none of those three routes to the connector.